**How should our alerting classify it when the Access Transparency log can't be shown to extend a checkpoint Anthropic signed for us earlier? I was going to file it under bad requests.**

Classify it as a verification failure, not a usage error. The transparency log (beta, read through the Compliance API) is append-only, and a checkpoint is a signed commitment to every entry up to that point. A consistency proof from `GET /v1/compliance/transparency_log/consistency` is how you confirm that the current log still holds everything your checkpoint covered, unchanged and in the same order. When the log once signed that checkpoint for you and can no longer prove it extends it, the check has failed, so keep that outcome apart from mistakes in your own request.